A running or late result anywhere in `messages` blocks compaction on demand in the Claude Messages API. It makes no difference whether the async calls behind those results are still working or have all ended. As long as such a result remains in the conversation, leave the `compaction` parameter out of the request. Setting it anyway gets a 400 `invalid_request_error`, returned before Claude is called, whose message includes `` `compaction` cannot be used with a running or late `tool_result` ``.